`GET /v1/organizations/rbac_roles/{rbac_role_id}/permissions` returns the permissions of a Claude Enterprise custom role as `rbac_role_permission` rows. Each row has a `resource`, meaning what the permission applies to, and an `action`, meaning what it grants there. A resource can be the organization's product features, a connector tool, a connector OAuth scope, one connector, or every connector. This Admin API endpoint requires `read:members`. In the Python SDK:

```python
client = anthropic.Anthropic()

permissions = client.beta.organization.rbac_roles.permissions.list(
    "rbac_role_01CdEfGhIjKlMnOpQrStUv", limit=20
)

for permission in permissions:
    print(permission.action)
```